**Is requests-per-minute one flat number per tier on the Claude API, whatever model I call?**

It depends on the model group. There are two sets of standard requests per minute (RPM) limits for the Messages API:

| Model groups | Start | Build | Scale |
| --- | --- | --- | --- |
| Claude Fable 5.2, Fable 5.1/5, Opus 5.6/5.5, Sonnet 5.6/5.5, Haiku 5.5 | 4,000 | 10,000 | 13,000 |
| Claude Opus 5, Opus 4.x, Sonnet 5, Sonnet 4.6, Haiku 4.5 | 1,000 | 5,000 | 10,000 |

Each listed group gets that figure as its own limit. On Start, for instance, Claude Sonnet 5 allows 1,000 RPM while the Sonnet 5.6/5.5 group allows 4,000. Limits may be enforced over shorter intervals than a minute, so brief bursts can still trigger errors.